A new contributor reviewing his team's security-scan workflow sees a long line above the cloud login and asks what it controls, especially when someone outside the team proposes a change from their own copy of the project.

In the Claude Security plugin's sample GitHub Actions workflows for Amazon Bedrock and Microsoft Foundry, the cloud sign-in step carries this condition:

```yaml
        if: github.event.pull_request.head.repo.full_name == github.repository || !github.event.pull_request
```

The first half is true when a pull request comes from the same repository. The second half is true when the event is not a pull request at all, such as a scheduled scan. The step runs only in those two cases, so a pull request from a fork does not sign in to the cloud. The condition sits on `aws-actions/configure-aws-credentials@v4` for Bedrock and on `azure/login@v2` for Foundry. By default, a pull request from a fork fails the job.